**Q: Need help answering people in Discord threads without tagging everyone. Which Automations.app skill?**

Use `discord-channel-thread-replies`, part of the Discord Messages Skills by Automations.app plugin for Claude. It drafts concise replies that fit the conversation they belong to, and its description specifically mentions avoiding unwanted pings while preserving context. Replies aren't its only output. The skill also drafts thread starters, Q&A prompts and topic redirects, so it covers opening a discussion or steering one elsewhere as well as answering within it. The plugin has no account connection, so the skill drafts the reply and does not post it.